**Giving MCP stdio servers the same project variable as hooks**

MCP (Model Context Protocol) servers of the stdio type were brought in line with hooks on May 11, 2026, when Claude Code 2.1.139 added a project directory variable to their environment. Plugin authors benefited as well, since commands in a plugin's config could reference the value. The variable was `CLAUDE_PROJECT_DIR`, written as `${CLAUDE_PROJECT_DIR}` in those plugin commands.